Writes to the 1-hour prompt cache cost more than writes at the default 5-minute duration, yet the longer duration can lower the total bill for the right workload. When Anthropic tested Claude Opus 5.6 on tasks containing long commands, the 1-hour cache reduced their cost by about 20–25 percent. That figure applies to tasks with long commands. Since the writes are more expensive, a developer should pick the duration that fits the workload.